**Q: Three different trials support one step of my forecast. Can the clinical-trial-forecast report just give each one its own "Anchored on" bullet?**

It cannot. The report style guide of Anthropic's clinical-trial-forecast skill, in the anthropics/life-sciences repository, requires each stage of the narrative to ground itself with exactly four bullets, one per label. A stage here is one step of the simulation model that the narrative walks through. The labels are:

- Anchored on
- Model choice
- Why not
- Swing

Several bullets with the same label in a row are never allowed. When several sources anchor a stage, as your three trials do, they go into that stage's table, and the stage keeps a single "Anchored on" bullet.